An Admin API key won't work for seeing which service accounts are members of a Claude API workspace, or for making a service account a member. Both tasks call for an OAuth access token that has the `org:admin` scope. With that token, a `POST` to `/v1/organizations/workspaces/{workspace_id}/service_accounts` is the Create Service Account Workspace Member call, and a `GET` to that identical path is the List Service Account Workspace Members call.